Lukas scaled his consultancy's scheduling backend from one worker process to many. Now, whenever the Zoom credential needs renewing, several workers try to renew it at the same moment and get in each other's way. He wonders which of them should be in charge.

The Zoom plugin for Claude calls this token refresh contention, and its High-Volume Meeting Platform pattern lists the fallback as "single token broker refresh under distributed lock." One component, the token broker, performs the refresh, and it does so while holding a distributed lock, a lock shared across the processes of a distributed system. In the plugin's architecture the Token Broker is one of the components that the Command Service uses, so Lukas would move refresh logic out of the individual workers and into it. For auth and the token broker, the use case points to the plugin's oauth skill, `oauth/SKILL.md`.